The contact-actions skill belongs to the Common Room plugin, a partner-built plugin in Anthropic's knowledge-work-plugins repository. Its message step applies when a seller enrolls named contacts, a list of 1 to 50 specific people, and the destination uses RoomieAI prompts. RoomieAI is the Common Room feature that writes those messages. In that case the skill tells Claude to offer a review of the messages first, using `commonroom_get_message_drafts`. Each call covers 10 contacts, and Claude is to keep calling until every named contact is covered, then apply the seller's edits.